A Model Context Protocol (MCP) client that wants to start work right away does not have to check versions in advance. Specification version 2026-07-28 allows it to bypass `server/discover` and send any request, such as `tools/list`, directly. The exception is a recommendation that stdio clients supporting both modern and legacy servers SHOULD probe first. The client that skips discovery must be ready for a version mismatch: if the server does not support the requested version, the failure to handle is `UnsupportedProtocolVersionError`.